An IT administrator at a publishing house flips one switch so editors can make mockups with Claude. An editor reports that the separate website, claude.ai/design, now works for her, but she still sees no design option inside her ordinary Claude chats.

This is expected on Team and Enterprise plans. Claude Design, which creates designs, prototypes, and microsites through conversation, is available in two places. One is inside conversations and the Artifacts tab, through the Design template. The other is standalone Claude Design at claude.ai/design. Each place has a setting of its own, and enabling one leaves the other unchanged. The administrator enabled only the standalone version, so he must turn on the Design template separately for the editor to use it in chats. The standalone version is also scheduled to close.